Repeated questions are avoided in Anthropic's commerce-builder plugin for Claude Code by keeping earlier findings in the project itself. `/add-commerce-flow` and `/author-commerce-evals` do not ask again; they read what `/scaffold-commerce-agent` or `/review-commerce-agent` learned and wrote down. That information is stored in the project's `CLAUDE.md` file, under the heading `## Commerce agent decision record`.